**Getting Claude to post on a schedule without a mention**

Work can arrive in a channel at a set time even though nobody has tagged @Claude that day. This happens when a person has described a task to Claude a single time, along with its timing, and Claude carries it out whenever the schedule comes around, placing the output in that channel. In Claude Tag, a scheduled, repeating task of this kind is called a routine.